The client tool round trip in the Claude Messages API spans two requests. Request one includes the tool definition, and Claude replies with a `tool_use` block naming the tool and its arguments. Between the requests, the application runs the operation, such as a weather lookup. Request two hands the output to Claude in a `tool_result` block, and Claude uses it to write the final answer to the user's question.